# Standard Claude Desktop and Claude Desktop on 3P compared

Claude Desktop on third-party (3P) is a deployment mode in which every model request goes to a provider that the organization configures, and that provider handles inference and billing. The choices are Google Cloud's Agent Platform, Amazon Bedrock (Amazon Bedrock Mantle included), Microsoft Foundry, Claude Platform on AWS, Claude Models on Google Cloud (Anthropic managed), a compatible LLM gateway that the organization operates, or the Anthropic API directly.

Users still get the full Claude Desktop experience. The Claude and Code tabs are both present, with file creation, multi-step research, and sub-agent coordination, and Unified Claude brings chats and longer tasks into one experience. The differences lie underneath.

| Component | Standard Claude Desktop | Claude Desktop on 3P |
| - | - | - |
| Inference | Anthropic API | The configured provider endpoint, or the Anthropic API |
| Web application | Loaded from claude.ai | Bundled inside the desktop app |
| Identity | Anthropic account | Random device identifier, plus an account where the deployment uses one |
| Conversation storage | Anthropic backend | The user's local disk, and the remote host for SSH remote sessions |
| Code execution sandbox | Local VM | The identical local VM |
| Configuration | Admin console at claude.ai | OS-native configuration (MDM-managed or per-user), a bootstrap server, or the claude.ai admin console |

MDM stands for mobile device management, the tooling that administrators use to push settings to devices.

The sandbox is the one row that does not change between the modes. When Claude Desktop on 3P runs a task, shell commands execute in a hardened virtual machine, file access is limited to the allowed folders, and web fetches are limited to the egress allowlist.